A company-wide software development lifecycle (SDLC) that no longer relies on hand-curated command allowlists was the result Anthropic reported, on August 7, 2026, for one customer with 550 employees. That customer standardized its SDLC by using managed settings to make Claude Code's auto mode the default for every employee. In auto mode, tool calls pass through a classifier built to block actions that are irreversible, destructive, or aimed outside the user's environment. The customer was Garner Health.